**Recipe: send a single Claude API call to a different URL in C#**

**Problem.** Your application shares one `AnthropicClient` from the Anthropic C# SDK. One call has to go to another base URL with its own timeout, and every other call should keep its current settings.

**Solution.** Call `WithOptions` on the client, pass a lambda that returns the adjusted options, and chain the request onto the result.

```csharp
using System;
using Anthropic;
using Anthropic.Models.Messages;

AnthropicClient client = new();

MessageCreateParams parameters = new()
{
    MaxTokens = 1024,
    Messages = [new UserMessageParam { Content = "Hello, Claude" }],
    Model = Model.ClaudeOpus5_6,
};

var message = await client
    .WithOptions(options =>
        options with
        {
            BaseUrl = "https://example.com",
            Timeout = TimeSpan.FromSeconds(42),
        }
    )
    .Messages.Create(parameters);

Console.WriteLine(message);
```

**How it works.** The C# `with` expression builds the modified options from the existing ones, listing only `BaseUrl` and `Timeout`. The change is temporary: `client` itself is not affected, and the call runs on the same connection and thread pools. Services expose `WithOptions` too.

**When the whole application needs the other URL.** Configure the client itself. `BaseUrl` defaults to `"https://api.anthropic.com"`, and its environment variable is `ANTHROPIC_BASE_URL`. Writing `new()` reads that variable along with `ANTHROPIC_API_KEY` (for `ApiKey`) and `ANTHROPIC_AUTH_TOKEN` (for `AuthToken`); those two credential properties have no default value. Manual and environment configuration can be mixed, so a program can set `new() { ApiKey = "my-anthropic-api-key" }` in code and leave the base URL to the environment.